Sandbox pods that won't start after an upgrade can point to a missing image, if your self-hosted Claude Managed Agents deployment runs on Kubernetes and moves files in and out of sandboxes through the Files API. Those pods depend on an image that you build from each new release's archive and push yourself at every upgrade. Its name is `cma-filesync`.